Only one slide in Luis's lecture deck bothers him: the third is a wall of text. He is about to type "make this better" to Claude, although he likes the other slides exactly as they are.

Claude for PowerPoint, the add-in for Pro, Max, Team, and Enterprise plans, can target individual slides or individual elements, with no need to regenerate the whole deck. The best practice that follows is to be specific about what should change. Luis can name the slide and the problem: "Simplify the text on slide 3, it's too dense." Another way is to select the slide and write "Simplify the text on this slide." Claude makes the edit while preserving formatting and the surrounding context, and Luis reviews the change before finalizing the deck.